The signing algorithm of a Claude Platform OAuth (beta) client assertion must be one of nine: `RS256`, `RS384`, `RS512`, `ES256`, `ES384`, `ES512`, `PS256`, `PS384` or `PS512`. Workload Identity Federation uses the same list. `auth.claude.com` rejects an assertion that uses anything else, and that includes the HMAC algorithms `HS256`, `HS384` and `HS512` as well as `none`.